**December 2025 usage is out of range**

A year-over-year comparison that reaches back into 2025 can't be built from Claude's Usage and Cost Analytics API (beta), whose earliest start date is January 1, 2026. The start must also lie within the last 456 days. Even inside those bounds, a full year takes many calls, because each covers 31 days at most. The legacy Usage and Cost API took any range and paged forward by bucket. In the newer API, the date bounds apply to `starting_at`.